# Briefing: safeguards in the tres-erp-rule-suggestions skill

The TRES Finance plugin's `tres-erp-rule-suggestions` skill guides the creation of ERP accounting rules for crypto organizations on Tres Finance. Four of its instructions limit what Claude may put into a rule set.

**Values must come from fetched data.** The skill writes an organization's data to local files, and rules draw only on them. Account UUIDs come from `chart_of_accounts.txt` and wallet identifiers from `wallets.txt`. An `asset_class` name has to match the verified list in `transaction_profile.txt` with exact spelling. Tags have to appear in the tags section, and an organization with no tags gets no tag-based rules.

**Some entries are not accounts.** During account lookup, the types `subsidiary`, `netsuite_class` and `netsuite_department` are always excluded. The reason is ID collision: the same internal ID can belong to both an account and a non-account entity.

**A lone generic inventory account is raised with the user.** In by_asset cost basis mode, where inventory follows asset class, a chart of accounts may offer only something like "Inventory Asset". Claude is told to point this out and to recommend per-asset inventory accounts for significant assets, instead of quietly sending everything to one catch-all.

**Coverage has four parts.** The skill counts a rule set as giving full coverage when every transaction hits at least one inventory rule, one income or expense rule, a fee rule and a gain/loss rule. The inventory rule can be asset-specific or a catch-all.